Moving a customer's traffic is how a platform on Claude Platform ends Enterprise Frontier Safeguards (EFS) for someone who applied directly to Anthropic. Such a customer starts on EFS when three user profile features reach `active`, after which the platform configures the customer's bucket and key and begins sending requests with the user profile ID. Continued EFS service depends on that status holding, so the platform keeps monitoring `human_review_exemption`, `cmek` and `storage`.